**Ten callbacks out of 80+ in the Zoom Video SDK for Windows**

Ten of the 80+ `IZoomVideoSDKDelegate` methods in the Zoom Video SDK for Windows are singled out as the ones that matter most. Session lifecycle accounts for `onSessionJoin`, `onSessionLeave` and `onError`; user events for `onUserJoin` and `onUserLeave`; video for `onUserVideoStatusChanged` and `onVideoCanvasSubscribeFail`. Audio, chat and share contribute one each: `onUserAudioStatusChanged`, `onChatNewMessageNotify` and `onUserShareStatusChanged`. This selection comes from the Zoom plugin's Delegate Methods Reference for Windows, which also says that all 80+ methods must still be implemented.